Kenji, a front-end developer at a car rental company, is building the box that shows customers a code to read out to a support agent. He has two candidates, a value stored in the backend's session record and a value that arrives through an event, and he must pick one.

According to the cobrowse-sdk troubleshooting guide in the Zoom plugin, a partner-built Claude plugin, the event wins. In a Zoom CoBrowse SDK integration, the PIN delivered here is to be treated as the authoritative support PIN for agent entry:

```js
session.on("pincode_updated")
```

The guide gives this as the fix for interfaces that show one PIN from the backend or session record and another from the SDK event, where agents see `Pin not found` or `Cobrowse code not found`. Kenji fills his box from `pincode_updated` and does not display the backend value.